The CAD adapter reference of the Claude for Manufacturing plugin, `cad-adapter.md`, gives Claude one instruction for the case where the needed Fusion document is not open: "say so and stop". The file explains that this "is not a degradation to work around, it's a precondition that isn't met yet." The Fusion backend can act only on a document already open in the desktop app on the user's machine.